**Which field flags a server tool call as still pending in a Claude API response?**

No such field exists. When Claude calls a server tool (one Anthropic runs) in parallel with a client tool (one your code runs), the API defers the server call and returns `stop_reason: "tool_use"` with no extra marker.

You detect it by matching IDs. Go through the `server_tool_use` blocks and check whether any result block in the response has a `tool_use_id` equal to each block's `id`. A call with no match is the deferred one. An `mcp_tool_use` block from the MCP connector works the same way. Server calls whose result block is already in that response are complete and require no action.